**`claude logs` says the background service did not respond, and attaching fails too. Can I fix it without killing my running agents?**

Yes. When attaching, peeking, or `claude logs` reports this, the Claude Code supervisor (the background service behind agent view, which is in research preview) has likely stalled. Stop it, then start a new one:

```bash
claude daemon stop --any --keep-workers
claude agents
```

The `--keep-workers` flag keeps your background sessions running through the restart. On macOS and Linux, run `claude agents` within about a minute of the old supervisor ending, or the sessions stop. If the stop command reports that it didn't stop the old process, deal with that process before running `claude agents`.